A coordinator agent that needs room for many subagents loses none of it by asking for advice. In a Claude Managed Agents (beta) multiagent session the limit is 25 child threads, and a consultation with the advisor, a model the primary thread can turn to mid-turn, does create a thread. That thread uses up no part of the limit, however, because advisor threads are exempt from it.